**Porting guide: moving a lead agent definition from Python to Java, PHP, C# or Go**

A team prototyped a lead agent for Claude Managed Agents (beta, header `managed-agents-2026-04-01`) with the Python SDK. `reviewer_agent` and `test_writer_agent` were created earlier:

```python
lead_agent = client.beta.agents.create(
    name="Engineering Lead",
    model="claude-opus-5-6",
    system="You coordinate engineering work. Delegate code review to the reviewer agent and test writing to the test agent.",
    tools=[{"type": "agent_toolset_20260401"}],
    multiagent={
        "type": "multiagent_20261001",
        "subagents": {
            "type": "enabled",
            "predefined_agents": [
                {"type": "agent", "id": reviewer_agent.id},
                {"type": "agent", "id": test_writer_agent.id},
            ],
        },
    },
)
```

Subagents are the agents that the lead delegates tasks to. Four field names in this configuration area are spelled differently in other SDKs:

| Python | Java, PHP | C#, Go |
| --- | --- | --- |
| `multiagent` | `multiagent` | `Multiagent` |
| `subagents` | `subagents` | `Subagents` |
| `workflows` | `workflows` | `Workflows` |
| `predefined_agents` | `predefinedAgents` | `PredefinedAgents` |

Check three behaviors while porting.

1. **Entry shapes.** The prototype uses `{"type": "agent", "id": agent.id}`. An entry can also add `"version": agent.version` to fix one version, be the plain ID string (shorthand for the unversioned object), or be `{"type": "self"}`, which lets copies of the lead do the work.
2. **A default that the code does not show.** The call never mentions `workflows`, yet the `multiagent_20261001` type enables dynamic workflows by default. These are programs the agent writes to run many agents in the background, and the lead can use them until they are turned off.
3. **The advisor's position.** An advisor is a model that the session's primary thread (its session-level event stream) consults mid-turn. It is a separate setting in the block, `"advisor": {"type": "enabled", "model": "<model id>"}`, and never an entry in the subagent list.

Amazon Bedrock accepts only the `coordinator` type. Neither `multiagent_20261001` nor advisor models are available there.